Last month Aisha's Claude Code plugin shipped with a single server integration written straight into its manifest. She is now adding a second one and wonders whether both belong there.

The field involved is `mcpServers` in `plugin.json`, which holds MCP server configuration. It can be a string path to a JSON file, defaulting to `./.mcp.json`, or an inline configuration object.

The plugin-dev manifest reference settles her case directly: with multiple servers, always use an external file. It reserves the inline form for simple plugins that have a single server defined in under 20 lines, and it recommends an external `.mcp.json` file for complex plugins. Aisha moves both definitions into that file and leaves a path in the manifest:

```json
{
  "mcpServers": "./.mcp.json"
}
```